Reading `response.content[0]` is an unsafe way to pull the answer out of a Claude Messages API response in Python. With current Claude models, the first item in `content` may be a thinking block instead of the answer text. The safer approach selects blocks by type and concatenates only the text ones. The Claude Cookbook's retrieval augmented generation (RAG) guide of July 2, 2024, which generates answers with `claude-haiku-5-5`, wraps this expression in a function named `get_text`.

```python
answer = "".join(block.text for block in response.content if block.type == "text")
```